Keeping track of the analyst behind a number is the stated aim of linking each figure to the original IDC document it came from. When IDC data appears in a vendor scorecard, competitive brief or sourced answer from Claude, that link leads back to the underlying IDC research. This claim comes from the Claude marketplace listing for IDC Quanta, the connector between Claude and IDC's research library.